The `zoom-meeting-sdk-electron` skill, part of the partner-built Zoom plugin in Anthropic's knowledge-work-plugins repository, describes the lifecycle of an Electron app built on the Zoom Meeting SDK in five stages:

```
init -> auth -> join/start -> in-meeting -> cleanup
```

Initialization comes first and authentication second. The app then joins or starts a meeting, passes through the in-meeting stage, and ends with cleanup. The skill attaches this sequence to its Lifecycle Workflow document, `concepts/lifecycle-workflow.md`.